An administrator who wants Claude Desktop on 3P to reach Microsoft Foundry through a proxy, such as `https://llm-gateway.example.com/foundry`, can swap out the standard address `https://RESOURCE.services.ai.azure.com/anthropic`. The proxy receives whatever credential Foundry itself would get, whether that is a user's Entra ID token, an API key or a helper script's output, so it should only be one that the organization operates. The complete URL with its path goes in **Azure AI Foundry base URL**, the string key `inferenceFoundryBaseUrl`, supported from version 2.110.0.